**What JSON do I put in the body when archiving an environment?**

None is needed in the documented requests. The Claude API's beta Archive Environment endpoint gets its input from the URL: it has a single path parameter, `environment_id`, a string such as `env_011CZkZ9X2dpNyB7HsEFoRfW`. You place that ID in the path `/v1/environments/{environment_id}/archive` and send a POST without a payload. The curl example for api.anthropic.com makes the empty body explicit with a `Content-Length: 0` header:

```bash
curl https://api.anthropic.com/v1/environments/env_011CZkZ9X2dpNyB7HsEFoRfW/archive \
    -X POST \
    -H 'Content-Length: 0' \
    -H 'anthropic-version: 2026-10-21' \
    -H 'anthropic-beta: managed-agents-2026-04-01' \
    -H "Authorization: Bearer $ANTHROPIC_API_KEY"
```

The Claude Platform on AWS and Google Cloud (Anthropic managed) examples carry no body either.